The web service that a platform developer maintains is written with `async` and `await` and calls Claude through `AsyncAnthropic`. She wants Claude to control a browser there, and she keeps guessing wrong about which module holds which class.

The beta browser toolset (`browser_toolset_20260801`) in the Anthropic Python SDK has a base class for this case. A driver for `AsyncAnthropic` subclasses `BetaAsyncAbstractBrowserToolset20260801`, whose members (browser actions such as `screenshot`), `_browser_state` and `close` are all `async def`.

```py
from anthropic.tools.browser import (
    BetaAsyncAbstractBrowserToolset20260801, BetaScreenshotResult, BetaToolsetCallContext,
)
from anthropic.types.beta import BetaBrowserScreenshotInput

class MyAsyncBrowser(BetaAsyncAbstractBrowserToolset20260801):
    async def screenshot(self, context: BetaToolsetCallContext, input: BetaBrowserScreenshotInput) -> BetaScreenshotResult:
        return BetaScreenshotResult(data=await self.backend.png_base64(input.tab_id))
```

Here `self.backend` is her own browser client, and the rest of the class is omitted. The imports come from three modules: driver classes and results from `anthropic.tools.browser`, errors such as `ToolError` from `anthropic.tools`, and the generated inputs, blocks and `*Param` types from `anthropic.types.beta`.